**Q: In the Claude desktop app's Code tab, my own computer is grayed out and says "Disabled by your organization." What happened?**

Your organization set the managed setting `disableDesktopLocalSessions` to `true`, which turns off Code sessions that run on the device (Claude Desktop v1.37937.0 or later). In the environment selector, the entry for your computer becomes unselectable and shows the tooltip **Disabled by your organization**. New sessions default to the first SSH connection if one is configured.

On Windows, the WSL entry is grayed out in the same way. Whether WSL sessions run on a managed device at all is governed separately from this key. You can still use SSH sessions to other hosts and cloud sessions.